Kofi already has a working integration with Claude. Two gaps remain: he wants Claude to work with his application's tools, and he judges output quality by skimming a few replies. He does not have nine hours for a full API course.

The "Build with the API" group in Claude Academy includes two short courses on these topics. "Tool use with the Messages API" has 9 lessons and takes 1.5 hr. "Introduction to evals" (evals is short for evaluations) has 4 lessons and takes 1 hr. Each course includes 1 quiz and a completion badge. Together they take 2.5 hours, compared with 9 hr for "Building with the Claude API" in the same group. Kofi can find both at academy.claude.com/courses.